An engineer is wiring a support-triage agent to her company's ticket tracker, which exposes its actions through an MCP server. She follows the hosted Managed Agents instructions for the MCP connector and for storing the token in a vault. Her agent, however, runs on a self-hosted Claude Managed Agents server, and she needs to know what else that requires.

A self-hosted server keeps an allowlist for MCP servers, and connecting one takes an entry on it. She adds the host of the tracker's MCP server to that allowlist.

If the tracker authenticates with OAuth credentials, a second host is involved: the token endpoint. To use OAuth credentials on a self-hosted server, she adds the token endpoint's host as well, so that both the MCP server's host and the token endpoint's host are allowed.